**Why the gateway is filed under the servers for now**

A theater box office uses Claude Enterprise to query seat maps all day. Its cluster limits outbound traffic, and a new company gateway at `10.20.0.15`, port 3128, must be allowed without interrupting sales staff.

The stack is a running MCP tunnel using the Helm chart's egress policy. A new value for `networkPolicy.egress.anthropic` can cut the old pods' connections, so that key stays as it is until a second egress policy change. The forward proxy is allowed through an `mcpServers` entry instead:

```yaml
mcpServers:
  - {cidr: 10.20.0.15/32, port: 3128}
```

The first `mcpServers` entry ends the default rule allowing pods in the release's namespace, so the box office's own MCP servers must be listed beside it.

A new install takes the direct route and gives `anthropic` the proxy's port and IP ranges:

```yaml
anthropic: {port: 3128, cidrs: [10.20.0.15/32]}
```